A marketing coordinator is mocking up one more headline-number box for an existing dashboard and needs the lettering sizes to match. The dashboard's KPI cards, the boxes showing headline numbers, come from the build-dashboard skill (`/build-dashboard`) in Anthropic's Data Analyst plugin (repository anthropics/knowledge-work-plugins). Three classes style a card's text:

```css
.kpi-label {
    font-size: 13px;
    color: var(--text-secondary);
    text-transform: uppercase;
    letter-spacing: 0.5px;
}

.kpi-value {
    font-size: 28px;
    font-weight: 700;
}

.kpi-change {
    font-size: 13px;
    font-weight: 500;
}
```

The label is 13px uppercase text in the secondary color with 0.5px letter spacing. The value is the largest element, at 28px and weight 700. The change figure returns to 13px, at weight 500. Those settings give her mockup the same hierarchy.